**Q: How do I word an Agent Skill so the .docx isn't repacked while its XML is still broken?**

Place an explicit gate between validation and the rebuild, and bold it. In a document editing Skill, where Claude edits the XML of an unpacked Word file and checks it with a validation script, the closing steps read:

```markdown
4. **Only proceed when validation passes**
5. Rebuild: `python ooxml/scripts/pack.py unpacked_dir/ output.docx`
6. Test the output document
```

Step 4 makes a passing validation the condition for going further. Step 5 runs the example Skill's `pack.py` script, which rebuilds `output.docx` from the contents of `unpacked_dir/`. Keep step 6 as well: the workflow doesn't stop at packing, and the rebuilt document gets tested afterward.